Four jobs come up when automating administration for a company that uses claude.ai under Claude Enterprise. Reading activity records, chats and files is done with the Compliance API. Totals for tokens and cost come from the Usage and Cost Analytics API. Reports on how people use Claude come from the Analytics APIs, and managing members and groups goes through the Admin API. The scopes on the Enterprise Admin API key decide which of these APIs the program can use.